The Zoom plugin's Contact Center troubleshooting guide, "Common Drift and Breaks", gives three numbered checks for a Zoom Contact Center app whose engagement context is missing. First, confirm the running context of the app. Second, confirm that the capabilities include the engagement APIs and events. Third, confirm the app manifest and feature toggles. The Zoom plugin is a partner-built Claude plugin in the anthropics/knowledge-work-plugins repository.